**Incident review: a tool that ran twice**

*Setting.* An MCP server offers a tool that creates support tickets. Its callers are agents from a self-hosted Claude Managed Agents deployment, and they present access tokens that the deployment received in exchange for workload authorization grants (JWTs that the deployment signs and trades at an OAuth authorization server).

*What happened.* The tool wrote a ticket, then called an internal notification service that rejected the call. The MCP server passed that rejection on to the deployment as a `401`. The deployment sent the request again, and a second ticket appeared.

*Cause.* The server reported a failure from inside a running tool with a status that belongs to token problems. For these deployments, `401` answers a missing or invalid token and `403` answers a missing scope. Once a tool has started, every failure must be reported as a tool error, because otherwise the deployment can resend the request and the tool runs twice.

*Fixes.*

1. Token handling now finishes before any action. The server verifies the token (introspection is the other permitted route) and checks its issuer, expiry, scope, and audience.
2. Failures after a tool starts are returned as tool errors.
3. The text of those errors was checked for tokens, which must stay out of tool results and tool descriptions.

*Verification.* Since the change touched the code that answers `401`, the team confirmed that bad tokens are still rejected. They took a working token, swapped two letters near its end, and sent it. They then sent a valid token issued for another audience. The server answered `401` both times, which is the required result for each test.